**Getting a 400 from Claude Mythos 5.2 on Bedrock after adding `cache_control` at the top level of the request. Why?**

A top-level `cache_control` asks for automatic prompt caching, and Amazon Bedrock's `bedrock-runtime` endpoint rejects it with a 400 error. You can't avoid this by changing Bedrock endpoints, because `bedrock-runtime` is the only one that serves Claude Mythos 5.2. Claude Fable 5.2 is served the same way and hits the same error.

The fix is to remove the top-level field and use explicit cache breakpoints instead, marking the cache points in the prompt yourself. The confusion is common because automatic caching is listed as supported for Bedrock in general, with `bedrock-runtime` as the exception.